**Getting JSON operational logs from the Claude apps gateway**

*Our log collector picks up the level from a JSON field, and I thought the gateway only prints those plain `[gateway]` text lines. Do I have to write a parser?*

You don't, as long as the gateway server runs Claude Code v2.1.319 or later. Add `CLAUDE_GATEWAY_LOG_FORMAT=json` to the Claude apps gateway's environment, and each line of the operational log (boot messages, warnings, upstream errors) comes out as a single JSON object with three fields: `severity`, `time`, and `message`. A startup line looks like this:

```json
{"severity":"INFO","time":"2026-11-04T17:03:21.512Z","message":"claude gateway listening on http://0.0.0.0:8080"}
```

Point your collector at `severity` to read the level of each operational line.